One word, "continue", is enough to restart Claude Fable 5 when it has promised an action in text and then ended its turn without the matching tool call. The phrase "go ahead and do it end to end" works too, and either reply also handles a request for permission that the model did not need. Both lapses are occasional and show up far into long sessions. Pairing the nudge with a checkpoint instruction, a prompt line stating when pausing for the user is appropriate, addresses this behavior, which is called early stopping.